# Audit memo: three findings in a team's Managed Agents cloud environments

This example memo reviews cloud environments for Claude Managed Agents (beta). An environment sets the network limits for the sandbox in which an agent's tools run.

**Finding 1: a create request has no `networking` field.** A request that leaves the field out might get `unrestricted` networking. *Fix:* send `networking` (C#, Go: `Networking`) in every create request, with type `limited` and only the needed hosts in `allowed_hosts`.

**Finding 2: `allow_package_managers` is `true`, but `packages` is empty.** It was switched on because the agent installs a library mid-run. The package manager hosts it opens cover every repository and path on `github.com`, `gitlab.com` and `bitbucket.org`. Anyone can publish there, and sandbox code can upload files there. *Fix:* set it to `false` and add only the registry hosts the agent needs to `allowed_hosts`. The value `true` is required when the environment's `packages` setting lists packages, which this one does not.

*Why it matters:* network access is granted per host, whatever the operation. A reachable Git host can be sent a `git push` as easily as a download, and the agent does not need a token of its own, because the sandbox can use a credential that someone hid in text the agent read. A prompt injection could copy files out through any such host.

**Finding 3: sessions started before last week's tightening are still running.** A running session can keep the old limits until it ends. *Fix:* after each tightening, including the two fixes above, start new sessions and stop those already in progress.